A homework helper for chemistry students catches refused answers from `claude-opus-5-6` and, through a hand-written wrapper, resends the whole question elsewhere. Its long explanations already continue across requests by token.

Those continuations use Resumable Messages, a Claude API beta enabled with the header `resumption-2026-10-08`. The feature works with fallback, in which another model takes over a turn that was refused. That is the job the wrapper was built to do.

Two warnings apply. A fallback credit token is different from a resumption token: it comes from a request made without Resumable Messages, so its retry must omit `resumption` as well. A resumption-enabled request holding a fallback credit token and no resumption token returns a 400 with `resumption_token_required`.

If the app instead asks Claude to continue with a new `user` message after a refusal, it must not run the tool calls. It sends error results for them.